**`client.Messages.Create` hands me a `Message`, and I need a response header. Where did the HTTP part go?**

The standard methods of the Anthropic C# SDK deserialize the Claude API's response into a C# class, so you get the parsed object. To reach the headers, the status code or the raw body, put `WithRawResponse` in front of the method call:

```csharp
var response = await client.WithRawResponse.Messages.Create(parameters);
var statusCode = response.StatusCode;
var headers = response.Headers;
```

Here `client` is your `AnthropicClient` and `parameters` is the same `MessageCreateParams` as before. The prefix isn't specific to messages. It works for any HTTP method call on a client or on a service.